**Blocking Bash writes to a protected file**

Keeping Bash commands from writing to a file like `.env` in the Claude Agent SDK is handled by the sandbox configuration, where the sandbox runs. A `PreToolUse` hook filtered to the Write and Edit tools leaves this route open: when Claude uses a Bash command to write `.env`, the hook's callback is not invoked. The limit comes from its matcher, `Write|Edit`, shown here in TypeScript:

```typescript
PreToolUse: [{ matcher: "Write|Edit", hooks: [protectEnvFiles] }]
```